**Q: To switch off our Claude for Government tenant restriction for a while, can I blank out the header value on the proxy? Empty should be the same as not sending it.**

The two cases behave differently. A request with no `Anthropic-Allowed-Tenant-Ids` header at all is not restricted by Claude for Government. A request where that allowlist header is present but empty is treated as malformed and rejected with HTTP 400 and the error code `tenant_restriction_header_invalid`. Blanking the value would therefore break requests through your proxy. The restriction is activated purely by the header's presence, so lifting it means the proxy stops sending the header. For the same reason, a device that bypasses your proxy is unrestricted.